# Questions about reading session events in Claude Managed Agents (TypeScript SDK)

**How can a client see a session's events without streaming?**

It can poll. The beta method `client.beta.sessions.events.list` returns an object whose `data` array holds the events, each with a `type` and an `id`.

```typescript
const events = await client.beta.sessions.events.list(session.id);
for (const event of events.data) {
  console.log(`${event.type}: ${event.id}`);
}
```

**In a streaming loop that handles custom tools, does the stream or the message come first?**

The stream. Open it, send the `user.message` while it is live, and consume events with `for await`.

```typescript
const stream = await client.beta.sessions.events.stream(session.id);
await client.beta.sessions.events.send(session.id, {
  events: [{ type: "user.message", content: [{ type: "text", text: "Run the tests." }] }],
});

loop: for await (const event of stream) {
  switch (event.type) {
    // handle agent.custom_tool_use here
    case "session.status_idle":
      if (event.stop_reason.type !== "requires_action") break loop;
      break;
  }
}
```

**Is every `session.status_idle` event a signal to stop reading?**

No. When `event.stop_reason.type` is `"requires_action"`, the session is waiting for the client, so the loop goes on streaming. Any other stop reason ends the loop.

**Does a single `for await` loop like this survive a lost connection?**

It does not. A simple custom-tool loop has no handling for dropped streams or restarts, and a tool error or a failed send stops it. A stream can fail, or end with no error before the turn is over. The Managed Agents reference custom tool loop covers these cases: it derives each call's state from the session's own events, so it can reconnect or restart, and it retries failed sends. That loop needs `@anthropic-ai/sdk` 1.19.0 or later.